While designing a fleet-maintenance agent on Claude Fable 5.2, an engineer sketches a step that tidies the conversation before every request: it reorders tool results, shortens old replies, and refreshes the instructions at the top.

The better design leaves sent history alone. Keep it append-only, meaning that each request repeats the earlier content unchanged and adds new content at the end. The exceptions are compaction and context editing. Compaction must keep no earlier turns after its summary to avoid an error.

Append-only history has two benefits: the cache hit rate stays high, and no thinking is dropped. Claude Fable 5.2 uses preserved thinking, so a change to the system prompt, the tools, or an earlier message invalidates the thinking blocks after it. New instructions belong in the newest turn or, where mid-conversation system messages are available, in an appended system message.